Standardization and retention close the list of eight best practices in the reconciliation skill of Anthropic's finance plugin. Standardization means using consistent templates and procedures across all accounts. Retention means maintaining reconciliations and their supporting detail according to the organization's document retention policy. The practice names no retention period of its own and defers to that policy.